# Lab session: mixing Jackson and Swagger annotations in Claude Java SDK structured outputs

In this lab you annotate one class and predict how the Claude Java SDK treats it when it derives the JSON schema for structured outputs, the feature that returns Claude's answer as schema-shaped JSON.

**Step 1: add constraints.** Type-specific constraints come from Swagger Core (OpenAPI 3), through `@Schema` and `@ArraySchema`.

```java
import io.swagger.v3.oas.annotations.media.ArraySchema;
import io.swagger.v3.oas.annotations.media.Schema;

static class Article {

    @ArraySchema(minItems = 1)
    public List<String> authors;

    public String title;

    @Schema(format = "date")
    public String publicationDate;

    public int pageCount;
}
```

**Step 2: add descriptions.** Jackson Databind annotations handle descriptions and decide which members are included or excluded. Put `@JsonClassDescription("One magazine article")` above `Article`, and put `@JsonPropertyDescription("The headline as printed")` above `title`. The first covers the class, and the second covers one field or getter method.

**Step 3: predict a collision.** *A Jackson annotation and a Swagger annotation set the same schema field. Which value is used?* The Jackson value, because Jackson takes precedence.

**Step 4: predict two failures.** `outputConfig(Article.class)` runs local validation, which checks the derived schema without sending a request. The API runs its own remote validation when the request arrives.

- *You use a constraint keyword that structured outputs doesn't support.* Local validation catches it, since it checks keywords. The Java SDK rejects unsupported constraints and doesn't transform the schema to remove them.
- *You replace `"date"` with an unsupported format.* The class might pass locally, because constraint values aren't validated there, and then cause a remote error.